Checking how much work is queued for self-hosted sandboxes, or shutting down their sessions and workers, is beta functionality in Claude Managed Agents. Availability covers Claude Platform on AWS, the Claude API, and Claude Models on Google Cloud (Anthropic managed), with beta status on all three. A developer on Google Cloud supplies a custom-written worker that talks to the Environments Work endpoints. The beta header for the feature is `managed-agents-2026-04-01`.